On a travel-planning app, users often press Stop before Claude's live, word-by-word answer has even begun. Tomás, who runs the app on version 0.5.5 of the Anthropic TypeScript SDK, put a hand-written check in front of every streaming call to see whether the user had already cancelled.

A later SDK release handles this case itself. The `signal` request option carries a cancellation signal, and a signal that has already fired is called aborted. Version 0.5.8 of anthropic-sdk-typescript, released on 2023-07-22, changed streaming so that a request throws an error immediately if an already aborted signal is passed in. After upgrading to 0.5.8 or later, Tomás can pass the signal as usual. His code must be ready to catch the error, because the streaming request fails at once when the cancellation came first.